An engineer building a market-research tool has two texts in his notes. One says what he wants written: a one-page brief covering seven topics. The other lists how to tell whether the brief is good enough. He is unsure whether to paste both into a single prompt.

Claude Managed Agents keeps them apart through the `user.define_outcome` event, part of the Managed Agents beta and the entry point to the Outcomes feature. The event hands the session two things, each with its own reader. The description of the deliverable goes to the writer agent, which produces the artifact. The rubric goes to the grader, a second agent whose only job is to check that artifact.

His first text therefore becomes the description and his second becomes the rubric. The rubric should be the more specific one, since each added detail is a check the grader can run.